**No load-time gap for pinned environment variables in Claude Code**

A person's `plugin.register` hook cannot set or unset a pinned environment variable while Claude Code is still loading plugins; the refusal is the one it would meet later in the session. The window runs from the first plugin's admission until the set serves. During it, each operation a plugin makes passes through the plugins admitted up to that point, even an operation left running between steps of the load, and the first of those plugins is the built-in `sec-default` mod.